**Q: I'm updating our cost spreadsheet and still have prompt cache reads on Claude Sonnet 5.5 at $0.20 per million tokens. Is that right?**

That figure is out of date. Anthropic cut the prompt cache read price on Claude Sonnet 5.5 in half, so tokens read from the prompt cache now cost $0.10 per million, down from $0.20. Reading ten million cached tokens on Claude Sonnet 5.5, for example, comes to $1.00 where it used to come to $2.00.

Enter the new number only in the Claude Sonnet 5.5 row of your spreadsheet. Cache read prices differ from one model to another, so $0.10 per million tokens is not a rate you can apply to every model.